Who should receive a misbehaving test depends on the evidence. If it passes locally, fails in CI and reads the wall clock or network, the usual cause is a hermeticity bug (reliance on outside conditions), so CODEOWNERS directs it to the test's owner and no infra incident applies. If it flakes more than 10% and the flakes cluster on a single runner class, resource contention there is an unverified hypothesis; the runner-infra owner gets it, along with a suggestion to skip the test temporarily with an expiry. Anthropic's On-Call Kit gives both as fictional example rows in its test-failures correlation table.